"Anthropic managed" is the default alternative to the beta Enterprise Frontier Safeguards (EFS). Both give access to Claude's most capable models and are checked by automated safety monitoring that Anthropic runs. They differ in storage: Anthropic managed keeps Sealed Safety Data (encrypted prompts, responses, and model reasoning) in Anthropic-managed storage, while EFS writes it to your bucket. On Anthropic managed, a small, specialized team at Anthropic or your team reviews flagged Safety Cases. Enterprise Data Controls covers that review choice and the encryption key.